Which client-error responses from the Claude API justify sending the request again? Just one status does, and only conditionally: 429, provided that a monthly spend cap did not trigger it. Invalid requests (400 `invalid_request_error`), bad or missing keys (401 `authentication_error`), payment problems (402 `billing_error`), disallowed operations (403 `permission_error`), unknown endpoints or models (404 `not_found_error`) and oversized requests (413 `request_too_large`) all fall outside the retryable set.